Tomás, a backend developer, sets his own API address in his shell. His company is managed in Anthropic's Enterprise Admin Console, and he cannot tell which AWS profile the company picked or how its sign-in interacts with his address. His admin has a related question: do centrally managed scripts see the address the organization sets?

Claude Code 2.1.336 answers both. For organizations managed in the Enterprise Admin Console, it added rows to `/status` that show the AWS profile the organization chose and how its sign-in relates to the user's own `ANTHROPIC_BASE_URL`. Tomás runs:

```
/status
```

For the admin, the same release changed managed hooks, managed MCP servers and credential helpers so that they no longer get an `ANTHROPIC_BASE_URL` that an Enterprise Admin Console organization sets.